Tomás, a data engineer, works in Claude Code with Opus 4.6 on Amazon Bedrock. His company created a named inference profile, and he wants all of his Opus 4.6 calls to go through it without changing how he selects the model.

One entry under `modelOverrides` in Claude Code's `settings.json` does the job. That setting maps Anthropic model IDs to provider-specific IDs, so the key is `claude-opus-4-6` and the value is the profile's ARN:

```json
{
  "modelOverrides": {
    "claude-opus-4-6": "arn:aws:bedrock:us-east-1:123456789012:inference-profile/example"
  }
}
```

With this in place, every call for Opus 4.6 is routed to the named Bedrock inference profile. Tomás replaces the example ARN with the one for his company's profile. The key works in user, project, local or managed settings, so he can keep it in his own `~/.claude/settings.json`.